# How to Test a Claude Code Mod

A mod is a Claude Code plugin whose behaviour lives in a hooks module. These steps follow the conventions of the `mods/` folder in the anthropics/claude-code repository.

1. **Know the layout.** Each mod folder is a complete plugin, with `.claude-plugin/plugin.json`, a `hooks/hooks.json` naming the module, and TypeScript under `hooks/` typed by `import type … from 'claude-code'` against declarations kept in the mods folder's `types/`. Running `claude --plugin-dir mods/diff` loads that mod from source.

2. **Name the test file.** Put it in the mod's `tests/` folder and name it for what it covers under `hooks/`: `register.test.ts` for `hooks/register.ts`, `git.test.ts` for `hooks/git/`. Anything several tests share belongs under `tests/fixtures/`, one export per file.

3. **Write the frame.** The file holds its imports, the tier the mod loads in, and one `describe` titled with the file's name.

```ts
import { describe, expect, mock, test, tier } from 'claude-code/testing'

tier('builtin')
```

4. **Answer the calls.** A test receives the engine's own `$` and a plugin's `on`. Each call on `$` passes through every hook of the mod as it ships. Hooks registered with `on` sit beneath the mod, and nothing lies under them, so an unanswered call throws and names its event. `ui.render` answers, with the node Claude Code draws.

5. **Mock the world.** The kit's `mock` answers from memory: `mock.env(on, variables)` covers `$.env`, `mock.store(on, entries)` covers `$.store`, and `mock.clock(on)` covers `$.clock`. The clock's `advance(ms)` resolves every wait the mod asked for (`$.clock.sleep`, `after`, `every`) as the clock crosses it.

6. **Run the tests.**

```
claude plugin test mods/diff
```